Claude Code (Anthropic's terminal coding assistant) and Computer Use (Anthropic's tools that let Claude interact with a desktop) demonstrate four key principles behind effective AI agents:

- Tool integration and usage
- Multi-step task execution
- Environmental interaction
- Autonomous problem-solving

Both applications show these principles in real implementations, which makes them good case studies for anyone learning how agents work.